Property/Segment Performance is Tab 6 of the Excel workbook in datapack-builder, a skill from Anthropic's Investment Banking plugin, and it is included only if applicable. The tab gives a detailed breakdown by business unit, property or segment. Its contents are revenue and profitability by segment, key metrics by location or product, segment-specific KPIs and comparative performance analysis. Revenue and EBITDA are formatted consistently with the financial tabs, while operational metrics use number format.